To cover a wide variety of tasks and offer users a less constrained experience, an application on the Claude API can supply Claude with basic tools and let it combine them in unexpected ways. A workflow, being a sequence of Claude calls fixed ahead of time, is far less flexible in what it can complete. The architecture that provides this breadth through tool combination is the agent.